Nadia maintains the endpoint monitoring agent on her company's laptops. Now that analysts use Cowork in Claude Desktop, she wants the vendor's sensor running there as well, and she finds that nothing is installed out of the box.

Claude Desktop has two string policy keys for running an EDR (endpoint detection and response) sensor in Claude Cowork, and neither is set by default. `coworkEDRIntegration` (beta) holds the full path of the EDR vendor's signed sensor package on the user's computer. If it isn't set, no package is installed, which explains what she saw. `coworkEDRIntegrationVendor` holds the EDR vendor's ID, written in lowercase.

As an administrator on a Team or Enterprise plan, she deploys them as system policies. On Windows, both keys are set at machine level, under `HKEY_LOCAL_MACHINE\SOFTWARE\Policies\Claude`. On macOS, policy keys go in a configuration profile for `com.anthropic.claudefordesktop`.